An architect at a fitness-class booking company is writing a one-page decision memo. The company will add Claude to its trainer dashboard, and she needs headings for comparing the ways to reach it.

Claude is available through the first-party Claude API and through cloud platforms on AWS, Google Cloud and Microsoft Azure. Four criteria drive the choice: infrastructure, feature availability, compliance requirements and pricing preferences.

The first-party Claude API gives direct access to the latest models and features, with Anthropic billing and support. It is best for new integrations and full feature access. A cloud platform integrates with that provider's billing and IAM, which suits existing cloud commitments, specific compliance requirements or consolidated cloud billing. Feature availability varies by platform, so her memo should check each feature the dashboard needs. Authentication differs too: a cloud platform uses its own credentials.